A yes from the user is meant to come before any change to a connected ad account. This rule takes the form of an instruction given to Claude: make no change to an account, whether on Google Ads, Meta, TikTok or another platform, until the user has agreed to it. The instruction belongs to PaidSync, the Claude marketplace plugin that connects Claude to a user's own ad accounts.